Lawve AI, a plugin in the Claude marketplace, organizes its library of legal AI skills by workflow. According to the plugin's listing, every skill covers one specific workflow. The listing names five examples: contract review, analysis of non-disclosure agreements (NDAs), compliance with the General Data Protection Regulation (GDPR), legal drafting, and jurisdiction-specific research.